A team at a furniture retailer saves every decision their Claude request checker makes into a database table. The table uses an auto-incrementing row number as its key, so nothing in it says whether two rows describe the same delivery.

The checker is an Inference hooks AI security server, an HTTPS service that Anthropic calls for allow or deny verdicts on governed requests. Inference hooks are limited to Claude Enterprise organizations. A server that records verdicts should key those records on the `webhook-id` header value. The header is unique for each delivery, and the single retry that Anthropic makes after a failed connection attempt reuses it. With that key, one delivery maps to one row:

```sql
CREATE TABLE verdicts (
  webhook_id TEXT PRIMARY KEY,
  action     TEXT NOT NULL
);
```

The handler reads the header and writes it to `webhook_id` when it stores the verdict.